**No refresh token after a customer links**

If a customer approved your app but you received no refresh token, check two things. First, look at the scope your back end requested. Linked billing, a beta feature of Claude Platform OAuth that bills Claude API requests to a customer's organization, uses this scope by default:

```json
"scope": "billing:attribution"
```

That value alone brings no refresh token. Second, confirm that the app has **Offline access** turned on. With the setting on, request `billing:attribution offline_access`. Before changing anything, decide from your back end's billing method whether a refresh token is needed at all.